After running a lookup, Gabriel's MCP server for a sailing club sends back only the raw result, leaving out the member's question.

In the tool loop of Model Context Protocol sampling, where servers request LLM generations via clients that declared `sampling.tools`, the follow-up carries the history in `messages`: the original user message, the assistant's `tool_use` blocks, then a user message of `tool_result` blocks. It includes `tools` again:

```json
{
  "method": "sampling/createMessage",
  "params": {
    "messages": [
      {"role": "user", "content": {"type": "text", "text": "What's the weather like in Paris?"}},
      {"role": "assistant", "content": [{"type": "tool_use", "id": "call_abc123", "name": "get_weather", "input": {"city": "Paris"}}]},
      {"role": "user", "content": [{"type": "tool_result", "toolUseId": "call_abc123", "content": [{"type": "text", "text": "Weather in Paris: 18°C, partly cloudy"}]}]}
    ],
    "tools": [{"name": "get_weather", "description": "Get current weather for a city", "inputSchema": {"type": "object", "properties": {"city": {"type": "string"}}, "required": ["city"]}}],
    "maxTokens": 1000
  }
}
```

Sampling is deprecated as of protocol version `2026-07-28`: new implementations SHOULD NOT adopt it, and Gabriel's SHOULD migrate to LLM provider APIs directly.